**Do I need to write my own SHA-256 challenge code for PKCE, and how long should the random strings be? Python back end, Sign in with Claude, pushed requests.**

The `authlib` package derives the challenge for you, and the standard `secrets` module produces the random values. Pass 32 to `token_urlsafe` for `state` and `nonce`, and 64 for the code verifier:

```python
import secrets
from authlib.oauth2.rfc7636 import create_s256_code_challenge

state = secrets.token_urlsafe(32)
nonce = secrets.token_urlsafe(32)
code_verifier = secrets.token_urlsafe(64)
code_challenge = create_s256_code_challenge(code_verifier)
```

Run these lines on every sign-in click. Send `state`, `nonce` and `code_challenge` to `https://auth.claude.com/v1/oauth/par` with `"code_challenge_method": "S256"`, and store `state`, `nonce` and the verifier in the user's session. Sign in with Claude is in beta, so its parameters can change.